A platform engineer at a freight company inherits a dispatch channel in Slack. He can see how Claude is configured there, but he cannot tell which values the channel set itself and which came from somewhere above it.

For channels set up for Claude Tag, the Anthropic Terraform provider's `anthropic_beta_claude_tag_slack_channel` data source has a read-only `sources` block. It has one member per setting: `enabled`, `environment_id`, `guest_policy`, `instructions`, `model` and `reply_mode`. Each names the settings level, such as the channel or the workspace, that the value comes from; `instructions` can name several. With `include_inherited = true`, `settings` holds what applies once the levels above are taken into account, and every member of `sources` names the level behind a value.

```hcl
data "anthropic_beta_claude_tag_slack_channel" "dispatch" {
  find_one_by = {
    slack_workspace_id = "T0123ABCD"
    slack_channel_id   = "C0456EFGH"
  }
  include_inherited = true
}

output "origins" {
  value = data.anthropic_beta_claude_tag_slack_channel.dispatch.sources
}
```